Instructions for Claude is where Global instructions live in the new Claude experience, the version that combines chat and Claude Cowork. You find it in Settings > Your Claude, or in Settings > Account if you have the older Settings layout. The scope is wider there: the standing instructions apply to every conversation, not just to Cowork sessions. You have the new experience if your message box no longer shows "Chat" and "Cowork" options.